**Reaching an internal MCP server from a self-hosted Managed Agents session**

An MCP server inside your network can be made usable to an agent by wrapping it in a custom tool, which is a tool you define rather than one built into Claude Managed Agents (beta). When the session runs in a self-hosted sandbox, that wrapper, like other custom tools, can be served from the sandbox. The component that serves them there is the environment worker.